Limited-sandbox restrictions in Claude Managed Agents (beta) sort Claude API calls by two things: what the call does, and which Claude organization owns its API key. For code in a cloud sandbox with `limited` networking, some calls fail with a key from any organization, including the one that runs the session. Other calls fail only when the key is owned by another organization.